**Q: NVIDIA OpenShell with Claude Managed Agents: what does the demo restrict, and does it need an SDK worker?**

The `openshell/` self-hosted demo in Anthropic's claude-quickstarts repository runs each session in its own NVIDIA OpenShell sandbox, governed by `policy.yaml`. That file holds a filesystem allowlist and one network rule, which covers six routes on `api.anthropic.com`. There is no SDK worker. The host runs the `ant` CLI poller, and the sandbox side uses the CLI too. Inside the sandbox, `ant beta:worker run` reads a per-session token from stdin through `--work-secret-file`. The environment key, which the host uses to poll the self-hosted environment's work queue, therefore never enters a sandbox.